**Fallback credit on Claude Platform on AWS: which models?**

*Does it match the Claude API's list? I'm specifically wondering about Mythos.*

It's close, but the Mythos models are missing. Fallback credit is the Messages API feature that bills previously cached tokens at the read price when you retry a refused request on another model. On Claude Platform on AWS it is in beta for eight models: Claude Fable 5.2, Claude Fable 5.1, Claude Fable 5, Claude Opus 5.6, Claude Opus 5.5, Claude Opus 5, Claude Sonnet 5.6 and Claude Sonnet 5.5.

Neither Claude Mythos 5.2 nor Claude Mythos 5.1 is listed for this platform, although both are on the Claude API's list for the feature.